# Worked Example: Revising a Group A Worksheet Under the `k12-lesson-differentiation` Rules

The `k12-lesson-differentiation` skill in Anthropic's `anthropics/k12-teacher-skills` repository produces tiered versions of a lesson, and its student documents call the below-level tier Group A. This example takes an imagined Group A draft and revises it against the skill's output contract, the file of hard requirements for document content.

**The opening lines.** The draft lists sentence supports at the top under "Use these if you get stuck." The contract wants these supports introduced universally, so the line becomes "You can use these sentence supports:".

**The organizer.** One task in the draft has a header announcing that it comes with extra support. On below-tier documents, the contract forbids any header, label or aside that separates scaffolded tasks from unscaffolded ones. The header is deleted, and the organizer remains as an ordinary part of that task's layout. An annotation frame or a sentence support would be handled the same way.

**The colors.** The draft shades its answer spaces in different colors and relies on the shading to show which is which. The accessibility rule assumes that the pages get photocopied, and it puts meaning in the words, never in color, position or decoration alone. The shading may stay, since color is welcome, but words must carry the same information.

**The answer spaces.** Each write-in space in the draft gets a label saying what goes in it. The draft also prints a number line with no instruction. Anything drawn rather than written must state its task in words, so a sentence is added telling the student what to do on the line.